A newly promoted head of people at a software startup has to propose which numbers leadership should watch each quarter. Her draft list is long and unsorted, mixing survey results with salary comparisons and departure counts.

The people-report skill, part of the human-resources plugin in Anthropic's knowledge-work-plugins repository, offers a way to sort it, because it groups its key metrics into four categories: retention, diversity, engagement, and productivity. Retention holds figures such as overall attrition rate and average tenure. Diversity holds representation, promotion rates by group, and pay equity analysis. Engagement holds survey scores and participation rates. Productivity holds revenue per employee and time to productivity for new hires. Her departure counts fall under retention, her salary comparisons under diversity as pay equity, and her survey results under engagement. She invokes the skill with `/people-report` followed by a report type.